**Asking a guest to authorize a Zoom App**

A participant who has not authorized a Zoom App needs a way to start that process. The guest mode example in the Zoom plugin, from Anthropic's `knowledge-work-plugins` repository, provides a button with the id `authorize-btn` and triggers the request when the person clicks it. If the prompt fails, the error is caught and written out with `console.error`. The Zoom Apps SDK method that issues the request is `zoomSdk.promptAuthorize()`.

```javascript
document.getElementById('authorize-btn').addEventListener('click', async () => {
  try {
    await zoomSdk.promptAuthorize();
  } catch (e) {
    console.error('Authorization prompt failed:', e);
  }
});
```